Nadia runs the build pipeline for a company's internal Claude Code plugins. Authors keep merging plugins with no author listed and names like `Deploy_Tools`, and the check in her pipeline never fails on them.

The check is `claude plugin validate`, and these cases produce `Validation passed with warnings`. That result means the manifest, `.claude-plugin/plugin.json`, loads but the validator found something to fix. Examples include an unknown top-level field that Claude Code strips, a `name` that isn't kebab-case (lowercase words joined by hyphens, as in `deploy-tools`), and a missing `version`, `description` or `author`.

To make such findings count against a build, Nadia passes `--strict`, which turns warnings into failures in CI:

```bash
claude plugin validate ./my-plugin --strict
```

With the flag in place, a plugin named `Deploy_Tools` or one lacking an `author` fails validation.